A finance student's three-statement model has several faults at once: margins look odd, the tabs are out of order, and assets differ from liabilities plus equity in two forecast years. He asks where a reviewer should begin.

According to the audit-xls skill in the earnings-reviewer plugin of Anthropic's GitHub repository anthropics/financial-services, the balance sheet (BS) comes first. Its note to Claude reads "BS balance first", and the reason given is that if the balance sheet doesn't balance, everything downstream is suspect.

The test is Total Assets = Total Liabilities + Equity, checked for every period. When it fails, the skill tells Claude to quantify the gap per period and trace where it breaks, and it says nothing else matters until this is fixed. An unbalanced balance sheet is graded Critical, the severity level for wrong output. The student's margins and tab order wait.